Coaches in a youth soccer league let an agent reshuffle fixtures after rainouts. Drafting a new schedule works every time, but the step that texts the change to parents seems to freeze. The league's volunteer developer has restarted the texting service twice and found it healthy.

The agent is probably waiting on him. In Claude Managed Agents, a beta feature, a custom tool call may need your tool confirmation. On a self-hosted sandbox, such a call can leave the session `idle` with a `requires_action` stop reason, which from the outside looks like a call that never returns. He should read the session's status and stop reason, then check whether the texting call is waiting for his confirmation. If the session shows `requires_action` and no confirmation is needed, the other explanation is that no worker or client serves the texting tool.